The annotation tools of the Zoom Cobrowse SDK include drawing, highlighting, a vanishing pen, a rectangle and a color picker. They are one of the features of this JavaScript library for real-time co-browsing, in which a support agent sees a customer's browser activity live. The list comes from the SDK overview in the zoom-cobrowse-sdk skill, part of the partner-built Zoom plugin in Anthropic's knowledge-work-plugins repository.